An IT administrator at an insurance firm, Ingrid, has three requests on her desk. A team lead wants to share one project's vulnerability reports with a colleague, a security analyst needs to work through issues on every project, and too many people are asking to start projects of their own.

Access control in Claude Security, in beta for users on Claude Enterprise plans, works at two levels. Each individual project can be shared with one of three roles: Full, Triage, or View. That covers the team lead's request. Across projects, admins use RBAC (role-based access control) to decide who can create projects and who can view, triage, or manage all projects. With RBAC, Ingrid can let the analyst triage all projects and can limit who is allowed to create new ones.